Ingrid's pull request to the Anthropic SDK for TypeScript passes its tests, yet CI fails it over missing release notes. Her first thought is to edit the release history file directly.

The `CLAUDE.md` of anthropics/anthropic-sdk-typescript explains that if `.version-manifest.json` exists, every PR adds a changelog entry or carries the `skip-changelog` label, and CI fails it otherwise. An entry is a new file in `.changelog/` under any name, such as `close-socket.md`. Its first line is a Conventional Commits subject (a type, then a summary):

```
fix(client): close the socket on timeout
```

Anything more that users need, such as migration notes, goes in a body: a blank line, then any Markdown. A footer in the body has no effect, so only a `!` marks an entry as breaking. Release automation moves entries into `CHANGELOG.md`, so Ingrid doesn't edit that file by hand.